Step one of the AI/ML data rights procedure in saas-msa-review, a skill in Anthropic's commercial-legal plugin (claude-for-legal repository), is the explicit grant. Claude asks whether the contract expressly lets the vendor use Customer Data, Customer Content or Usage Data for AI training, model improvement or ML development. For the purchasing side, the skill says this is usually a no, since the customer would be subsidizing the vendor's product and possibly leaking competitive information. For the sales side, it is revenue if obtained and reputation risk if abused.